A professor has been asked to take over a law school clinic next semester. She has to get the clinic organized, bring in a new group of students, handle incoming clients consistently, keep an eye on deadlines, and pass open cases along when the students leave. She wonders whether one tool covers that whole cycle.

Legal Clinic, a plugin listed in the Claude marketplace at claude.com/marketplace/plugins/legal-clinic, is described as covering those stages. According to its listing, it sets up the clinic, onboards students, runs structured intake, tracks deadlines "with malpractice-aware caution," and hands off cases at semester end. The listing also says the plugin is "built within ABA Formal Op. 512." To get it, she opens the listing page and uses its "Add to Claude" link.